A university library's catalog system runs on Java. Its maintainer wants Claude to suggest subject tags for newly acquired books and needs to know which dependency to add and how the first request is built.

The Anthropic Java SDK, available on Maven Central, is the route to Claude Platform. Version 3.27.0 is added with this line:

```kotlin
implementation("com.anthropic:anthropic-java:3.27.0")
```

`AnthropicOkHttpClient.fromEnv()` creates the client. Parameters for the Messages API are assembled with `MessageCreateParams.builder()`, where `Model.CLAUDE_OPUS_5_6` picks Claude Opus 5.6 and `addUserMessage` supplies the user's text.

```java
import com.anthropic.client.okhttp.AnthropicOkHttpClient;
import com.anthropic.models.messages.MessageCreateParams;
import com.anthropic.models.messages.Model;

static void main() {
    var client = AnthropicOkHttpClient.fromEnv();
    var message = client.messages().create(MessageCreateParams.builder()
        .model(Model.CLAUDE_OPUS_5_6)
        .maxTokens(1024)
        .addUserMessage("Hello, Claude")
        .build());
    IO.println(message.content());
}
```

Both `messages()` and `content()` are method calls in Java. The maintainer reads Claude's reply from `message.content()` and later passes a book's title and summary to `addUserMessage`.